**Debugging a Claude API prompt that keeps getting misunderstood**

*Claude answers a different question than the one I meant. Logs show only the final text. Where do I start?*

First establish whether Claude thought at all. Look for `thinking` blocks in `content`, and read `usage.output_tokens_details.thinking_tokens`. A block with no text doesn't mean that thinking was skipped, because many models default to `display` set to `"omitted"`, which returns a signature only.

Then send the same request again with `display` set to `"summarized"` in the `thinking` field. The summary shows where Claude misread the prompt, which points to the wording to fix. Claude Opus 5.6 and Claude Sonnet 5.6 can still return an empty block under that setting.